In a tabletop map generator, a blank speech bubble flashes on screen just before Claude's answer. The developer traces it to a streamed reasoning fragment whose text is an empty string and files it as an API bug.

An empty `thinking` string in a `thinking_delta` event is normal in a Messages API stream. Under the thinking display setting `"omitted"` or `"updates"` (beta), a thinking block that holds reasoning still sends at least one empty `thinking_delta`, followed by its signature in a `signature_delta` event. `"omitted"` is the default on Claude 4.7 and later models and on Claude Mythos Preview.

A block that does have text can also start with empty deltas, so an empty first fragment doesn't show that nothing will follow. The generator should draw the bubble on the first non-empty `thinking` value and keep reading until `content_block_stop`.